**Design note: an invoice extractor on Claude Opus 5.6**

The service sends invoice text to the Claude API and uses JSON outputs (`output_config.format`) to hold the reply to a schema.

*Schema.* Some invoices lack a due date, and the prompt permits leaving it missing. Every possible reply needs a place in the schema, so the field accepts `null`:

```json
{
  "type": "object",
  "properties": {
    "vendor": {"type": "string"},
    "due_date": {"type": ["string", "null"]}
  },
  "required": ["vendor", "due_date"],
  "additionalProperties": false
}
```

*Compilation.* All requests share this schema. The first one is slower because of a one-time compile, and subsequent ones use a 24-hour cache. Claude Opus 5.6, like Claude Sonnet 5.6, can recompile a JSON output schema that it has seen before, and compiling often can bring a 429 or 529, so the client handles both codes.

*Limits.* `max_tokens` is set to roughly double the expected output, because output that is never returned can count toward the limit. Idle timeouts on streams are generous: structured outputs arrive in larger pieces, and pings can come 30 seconds apart in a long pause.

*Retries.* When output never matches the schema, `stop_reason` is `"schema_enforcement_failed"`. The service resends once, since a new attempt can succeed. On a message thread the resend would be a new thread, and server tools, if added later, could run again. A repeat failure prompts a check that prompt and schema name identical keys and values. A document with no vendor, or a case that the schema cannot express, rarely improves on resending, so it is logged or handed to a person.